A fantasy-football agent reviews a roster by looking up one player, returning to the model, then looking up the next. Each Claude API call seems quick, yet a full review drags.

Every call in a multi-turn agent pays its own time to first token (TTFT), so the number of calls is often the dominant latency term. The aim is fewer calls, and calls that overlap.

For fewer calls, the lookup tool can accept several player IDs at once, balanced against input tokens and context growth. The predictable roster fetch can run before the first model call, with its results in the first user turn. For overlap, when the model calls several independent tools in one response, the application runs them concurrently and returns every result in a single user message, before any text. Tools with side effects or ordering requirements may need to stay sequential.